An organization whose workload identities come from a commercial product does not have to switch to SPIRE to federate with the Claude API. What matters is that the product issues SPIFFE-conformant identities and emits them as OIDC-compatible JWT-SVIDs (signed JSON Web Tokens). Anthropic federates with any implementation meeting that bar. SPIRE is one such option: the open-source reference implementation of the CNCF standard for issuing identity to workloads, which is called SPIFFE.